The Bubble MCP (beta) offers a path from Claude Code into Bubble, a visual app builder. Among the requests that Bubble's Claude marketplace listing says users can make is: "Import an app you started in Claude Code and keep building on it visually". The user asks Claude to bring the existing app over and then continues working on it visually in Bubble.